**The `messages` list in a Python program for Claude async tools**

`messages` is the conversation that Anthropic's Python async tool loop sends with every Messages API request. It begins with a single `user` entry:

```python
messages: list[MessageParam] = [
    {
        "role": "user",
        "content": "Run the tests of the api package and tell me what failed.",
    }
]
```

From there it grows in two ways. A response from Claude is appended as `{"role": "assistant", "content": content}`, where `content` holds the response's content blocks. Tool results are stored under the `user` role, in a message whose content is a list of `tool_result` blocks.